**How to build agents from modular parts**

Because new AI capabilities and features appear regularly, Anthropic's guide "Building effective AI agents" recommends modular design, so that an agent's capabilities can evolve without a radical redesign of the infrastructure. In its words, "Your architecture should bend with progress, not break under it." One way to get there is a composition pattern, in which agents are assembled from separately defined parts.

1. **Centralize the prompts.** Define them in centralized configuration files or libraries. These can include templates for different reasoning styles, such as analytical, creative and technical, or for different roles.
2. **Make each tool a discrete, reusable module.** A system might have one module for web search, another for database queries and a third for email composition.
3. **Define agents as needed.** Give each agent only the tools or resources that its assigned task requires. With prompts and tools already in place, a developer can define an agent quickly during development by selecting from the predefined resources.
4. **Integrate new tools as they arrive.** A componentized architecture has natural integration points, so new capabilities can be added without system-wide refactoring.
5. **Improve prompting in one place.** An update to the central configuration rolls an enhanced prompting technique out to all agents.

According to the guide, agents built this way can scale organically, and it singles out those built on frameworks like LangGraph or Mastra as particularly suited to this.